**Could you show me what attaching a Bundle to a Slack channel looks like with the Anthropic Terraform provider? I learn faster from code.**

The provider's documentation gives this example, built on the `anthropic_beta_claude_tag_bundle_target` resource:

```terraform
resource "anthropic_beta_claude_tag_bundle_target" "example_beta_claude_tag_bundle_target" {
  bundle_id        = "capp_011CZkZjLP1cWxj5EtMmdgbq"
  slack_channel_id = "slch_01SvpyRQK3nN6eH9uhRA7n1q"
  type             = "slack_channel"
}
```

Three arguments are set. `bundle_id` names the Bundle with an identifier that starts with `capp_`. `slack_channel_id` names the destination with an identifier that starts with `slch_`, which is the channel object's `id` and not Slack's `channel_id`. `type` is `"slack_channel"`, one of its two available values, the other being "slack_workspace". Changing any of these three arguments later destroys and re-creates the resource.